**Q: I'm making slides and want to cite Anthropic's report as showing how most AI users verify Claude's answers. Is that a fair reading?**

No. The Anthropic Education Report "How people check Claude's work" (2026-09-10) explicitly made no prevalence claims about AI users broadly. Its data came from 129 interviews, 94 of them complete, with Claude Academy registrants who were self-selected and motivated, and whose practices likely sit above a general-population baseline. The sample skewed experienced and technical, so the difficulties of newer users are underrepresented. Everything was self-reported, and dramatic failures are likely over-represented compared with forgettable ones. A fair slide would describe the findings as a catalog of practices in that particular group and would not present them as a universal benchmark.